**"Organization default" in the custom role editor**

"Organization default" is the value that the Default model setting has in the Models tab of the Claude Enterprise custom role editor until someone chooses a specific model. A role left this way has no default model of its own, so the organization's default applies to its members. When you do choose a specific model for the role, the selection is limited: only models that the role has access to can be selected.